**Q: I'm new to Claude Managed Agents. I'd like one built-in tool to behave differently from the rest. How do I single it out?**

Add an entry for it to the `configs` array of your `agent_toolset_20260401` object, which is the toolset of Anthropic's prebuilt agent tools. Each entry overrides the defaults for exactly one tool and looks like `{ "name": "...", "type": "...", "enabled": bool, "permission_policy": {...} }`. The `name` says which tool you mean: `bash`, `read`, `write`, `edit`, `glob`, `grep`, `web_fetch` or `web_search`. Entries for `web_search` and `web_fetch` accept web settings in addition to those fields. Here `bash` is switched off:

```json
{
  "type": "agent_toolset_20260401",
  "configs": [{ "name": "bash", "enabled": false }]
}
```